# Help desk questions after Claude Desktop v18.35363.2 (2026-12-04)

## General changes

**My Windows on Arm laptop had the x64 version of Claude. Why did it switch?**
That was intended. Starting with 18.35363.0, an x64 install on such a computer moved to the Arm version when it next updated.

**Why does my downloaded file have underscores in its name?**
The file skipped the save dialog. For downloads and automatic saves of that kind, the release replaced characters such as emoji, quotes and ampersands with underscores.

## Third-party deployments

The remaining answers apply where Claude Desktop is deployed with a third-party provider.

**Enter no longer approves anything in Cowork. What do I press?**
On most Cowork approval cards, use Ctrl+Enter to allow once, or Cmd+Enter on macOS. Esc declines. The release removed Enter alone and the number keys as shortcuts on those cards.

**Can Enter give me a new line in Code?**
Yes, where the Code tab is on. The release added a Keyboard shortcuts page to Settings with that option. Press Cmd+/ on macOS, or Ctrl+/ on Windows and Linux, to open it. The same page lets you change shortcuts or turn them off, and default shortcuts follow the keyboard layout.

**Where did the System page go?**
It was renamed Desktop app when Settings took on the layout used on claude.ai. Pages were regrouped in that change, and System was one of several that got new names.

**I can't find the Directory dialog. How do I browse plugins?**
The release pointed people to Customize > Plugins > Discover instead.